Lucía teaches an internal workshop on extending Claude Code. She has read the plugin-dev guidance on packaging knowledge and workflows for Claude, and she wants the complete method behind it for her more advanced attendees. The skill-development skill in the plugin-dev plugin (anthropics/claude-plugins-official) points to a bundled reference file for this purpose:

```
references/skill-creator-original.md
```

The skill lists the file under its reference files, describes it as the "Full original skill-creator content", and directs readers there for the complete skill-creator methodology. The path is relative to the skill's own directory, `plugins/plugin-dev/skills/skill-development/`. A references/ directory holds documentation meant to be loaded into context as needed, so the placement matches the skill's own advice on progressive disclosure: core concepts stay in SKILL.md, detailed material goes in references/, and SKILL.md mentions the file so that Claude knows where to find it.